**One-page briefing for a finance director: Claude spend by accounting code**

*What it is.* Claude Enterprise has a beta feature called project tags. Your organization attaches labels to its claude.ai projects, and usage and cost reports are then grouped by those labels. The category is yours to choose: cost center is the typical example, but any category works. Engineers can apply the labels from your own systems through the Admin API, one of the Claude Platform APIs.

*What it answers.* The feature suits two finance needs in particular. The first is chargeback, where Claude spend is assigned to a cost center, a client-matter number or another code that your organization already uses. The second is a rollup, where several projects are shown as a single total because they carry the same label.

*How timing works.* Usage is credited to the value that the project held when the usage occurred. Suppose a project labeled `cost_code` `CC-4410` is relabeled `CC-2075` partway through a quarter. Work done under the first label counts toward `CC-4410`, and work done after the change counts toward `CC-2075`.

*Who can use it.* Check the organization type before planning any reports. Project tags are for Claude Enterprise organizations, and the organization needs access to the feature. A Claude Console organization has a different route: it breaks cost down by workspace, using the Usage and Cost Analytics API.